"Anything starting with `claude_file_` is an upload" looked like a safe rule to the developer of a ski resort's document sync, who used it to pick download endpoints for files in claude.ai chats. The rule fails, because one prefix can turn up in more than one array of a Compliance API message.

Anthropic's example response for Get chat messages shows the overlap in a single chat:

| Message | Array | ID | File |
|---|---|---|---|
| user | `files` | `claude_file_01UaT9wBcDfGhJkLmNpQrSv7` | `dashboard_mockup_v1.pdf` |
| assistant | `generated_files` | `claude_gen_file_01TbR8wAcCeFhJkLnPqStUvX` | `requirements_summary.csv` |
| assistant | `generated_files` | `claude_file_01Qm7RzKdTgWnYbVx3HcLpE5` | `requirements_tracker.xlsx` |

The XLSX shares its prefix with the user's PDF, yet the assistant created it through tool use, and it belongs to the content endpoint for `generated_files`. The sync should send each `id` to the endpoint of the array that listed it. These endpoints are available only to Claude Enterprise organizations.